**Estimating context use by character count for Claude Sonnet 5.6**

*My loader measures text in characters, not tokens. About how many characters fill Claude Sonnet 5.6's context window?*

Roughly 2.5 million Unicode characters, or about 555k words, fill the 1M-token context window of Claude Sonnet 5.6. Those estimates apply to the current tokenizer, the component that splits text into tokens, which was introduced with Claude Opus 4.7.

Ratios that you tuned on older models will overestimate what fits. Models from before that tokenizer packed about 750k words into 1M tokens, so the same text takes up more tokens on the current one. Both word counts and the character count are approximations, so leave some margin in your loader's cutoff.